The freshness calculation in the Model Context Protocol (MCP), specification version 2026-07-28, uses the local time at which the client received the response, called `t_received`, and the server's `ttlMs` hint in milliseconds. The cached response counts as fresh while this holds:

```
now < t_received + ttlMs
```

After the time-to-live expires, the response is stale, and the client SHOULD re-fetch it the next time the data is accessed.